Whether you sent requests too often or ran into a monthly spend cap, the Claude API answers with the same status and type, yet the right reaction differs. Excess request volume produces an error that may be retried. The spend cap produces one that is excluded from retries. Retry code therefore has to know the cause whenever it receives HTTP 429 with `rate_limit_error`.